**Setup code for the Claude Cookbook vision-with-tools recipe (Python)**

The setup of the "Using vision with tools" recipe installs two packages, `anthropic` and `IPython`, then makes three imports. `base64` encodes the image file, `Anthropic` is the Claude API client class, and `Image` from `IPython.display` shows the nutrition label. The client is created with no arguments, and the model identifier `claude-opus-5-5` is stored in a constant called `MODEL_NAME` for the later request.

```python
%pip install anthropic IPython
```

```python
import base64
from anthropic import Anthropic
from IPython.display import Image

client = Anthropic()
MODEL_NAME = "claude-opus-5-5"
```